A 400 error is the result of a Terraform apply that sets a workspace privacy member for which Anthropic has not yet enabled the organization. Two enablements matter. External Storage must be enabled ahead of setting `transcripts_storage` or an `external` `safeguards_storage`, and human review control must be enabled ahead of setting `human_review`. All of these members belong to the `inference_data_privacy` block of the `anthropic_beta_workspace` resource in the public beta Anthropic Terraform provider.